Claude Fable 5.2 and Claude Mythos 5.2 reason before almost every reply once effort is `high` or above. Adaptive thinking, the Claude API mode where Claude decides how much to reason, does allow easy queries to be answered directly, but models differ in how often they take that route. To reduce thinking on Claude Fable 5.2, lower the effort level. Anthropic's testing found that telling this model to answer directly without deliberating did not stop it from thinking at `medium` effort and above.